Chartography is the benchmark where an advisor pairing did worst in Anthropic's measurements. Claude Opus 5.5 at `low` effort was the executor, the model running the loop, and Claude Fable 5.1 was the advisor it could call through the advisor tool (beta). It called on 1 of 300 tasks. The pairing scored 61.7, which is 7 points under the executor alone and beyond run-to-run noise, for about the same cost. An advisor that is not consulted cannot help: pairings with rare or no consultation scored within noise of the executor alone, or lower.